An online shop's support agent, built by Fatima on Claude Sonnet 5.5, gets a refund tool only after the customer has picked an order. Her code swaps the tool list halfway through the chat, and on her API account, created after August 31, 2026, the Messages API returns an error.

Tools are part of the context that preserved thinking checks. A thinking block, Claude's encrypted reasoning record, has to return with the same system prompt, tools, and messages that produced it. On Claude Sonnet 5.5 this holds for accounts created on or after August 31, 2026 (00:00 UTC).

Mid-conversation tool changes, a beta feature, fit her case. They let developers add or remove tools during a conversation without editing earlier turns, so she can introduce the refund tool when it is needed. The feature's documentation gives availability on Amazon Bedrock, Google Cloud Vertex AI, and Microsoft Foundry.